**QueryFileMetadata, ModifyMetadata and ListAllChildren**

`QueryFileMetadata`, `ModifyMetadata` and `ListAllChildren` are three File Management operations in the Zoom Docs API. The first gets a file's metadata, the second modifies that metadata, and the third lists all children of a file. The two metadata operations share one path and differ only by HTTP method. The Zoom plugin's reference in Anthropic's knowledge-work-plugins repository gives these endpoints:

```
GET   /docs/files/{fileId}            QueryFileMetadata
PATCH /docs/files/{fileId}            ModifyMetadata
GET   /docs/files/{fileId}/children   ListAllChildren
```